**Compose user here. Would `docker compose restart cma-server` alone bring risk detection back? My self-hosted Managed Agents startup log has `the database has not applied`.**

That message means the migration must run again, and on Docker Compose the fix takes two commands in this order:

```bash
docker compose up -d
docker compose restart cma-server
```

Check your shell before the first one. Run `docker compose up` only in a terminal with no `ANTHROPIC_`, `CMA_`, `SSL_CERT_`, or proxy variables set. Also use the same `COMPOSE_FILE` value or `-f` options that started the self-hosted Claude Managed Agents stack. Finish any searching of the server log, with `docker compose logs migrate cma-server`, before you restart.